**Q: How close does a receipt file have to be to match an expense in month-end-prep?**

The amount must match within ± 0.50 and the date within 3 days. Anthropic's month-end-prep skill, in the Small Business plugin, applies this test to each expense above 25 that has no attached document in the ledger. Both figures, 25 and 0.50, are in the business's currency.

A match is noted as "receipt on file," and an expense with no match is flagged as "missing receipt." Claude is told to list the missing ones. You can then supply the file or mark the item "receipt not required," which suits a case such as a recurring auto-pay that has no receipt.